**MCP Inspector CLI catalog writes and a running web client**

`servers/add`, `servers/edit` and `servers/remove`, the MCP Inspector CLI methods that write the catalog of named servers, take effect in an Inspector web client that is already running: the web client picks up the change. The CLI methods and the web client's server list go through the same code. After the rename below, for example, a running web client picks up the name `my-renamed-server`.

```bash
mcp-inspector --cli --method servers/edit --server my-server --rename my-renamed-server
```